**Q: My MCP server runs behind a load balancer. When a tool asks the user a question mid-call, the answer can land on a different instance. What options did people have for this?**

MCP proposal SEP-2322, "Multi Round-Trip Requests" (Standards Track, created 2026-02-03), describes this exact situation. One instance sends an elicitation request, which is the server asking for input during a tool call, and the reply reaches another instance. The proposal names two approaches that existed then: a persistent storage layer shared across all server instances, or statefulness in the load balancer. It lists drawbacks for both and proposes a new mechanism. SEP-2322 has Final status and is preserved as a historical record of the accepted design, so take binding requirements from the current MCP specification and its changelog.